**Q: Honestly, multiple requests sounds like more code and more hassle. Isn't one really thorough prompt to Claude the better engineering choice?**

Chaining can look like extra work, but it often produces more reliable results than cramming everything into a single, complex prompt. Chaining means dividing a large task into smaller subtasks and sending Claude a sequence of focused requests.

A thorough prompt has limits. When Claude writes technical articles from a prompt loaded with "DO NOT" constraints, it sometimes still breaks them, for example by using emojis or keeping an unprofessional tone. Adding one follow-up request that asks for a revision with specific instructions gives Claude a clear, focused task. The extra step is most useful for complex tasks with many constraints.